**One team here builds on Claude Managed Agents and another calls the Messages API. Can both reach the same private MCP servers through an MCP tunnel?**

Yes. MCP tunnels on Claude Platform (research preview) route traffic to MCP servers in your private network, and those servers can be used in two ways once the tunnel stack is running inside that network.

The Managed Agents team adds a tunneled MCP server to an agent while creating a session, using the **Create session** dialog box on the Claude Console's Sessions page. The other team can call the same tunneled servers from the Messages API. Neither route works until the stack has dialed in with the tunnel token and the tunnel has an active CA certificate.